“Couldn’t verify access”, when it follows a refresh of a linked cloud account in Claude Platform's Verification Portal, has three possible explanations. The access may have been removed, it may be set up in a way that the portal no longer accepts, or it may never have been set up. The remedy is to grant access again, and the account remains linked in the meantime.